**Q: Wiring a REST API into GraphQL with Apollo. Anything in GraphOS MCP Tools for that?**

Use Connectors Spec, whose tool name is ApolloConnectorsSpec. GraphOS MCP Tools is the Claude marketplace listing for Apollo GraphOS Tools, a hosted MCP server for AI coding agents, and Connectors Spec is the one of its three tools aimed at this work. It hands the agent the official Apollo Connectors specification, which is meant for creating REST-to-GraphQL integrations and for modifying existing ones. The other two tools, ApolloDocsSearch and ApolloDocsRead, deal with searching and reading Apollo's documentation.